**`CLAUDE_STREAM_IDLE_TIMEOUT_MS` on Amazon Bedrock**

On Amazon Bedrock, `CLAUDE_STREAM_IDLE_TIMEOUT_MS=300000` stopped being enough by itself to cut a reply at 5 minutes while keep-alive pings were still arriving. Claude Code 2.1.359 (January 5, 2027) made that case require a second variable as well:

```
CLAUDE_STREAM_IDLE_TIMEOUT_MS=300000
CLAUDE_ENABLE_BYTE_WATCHDOG=0
```

That release also changed `--include-partial-messages` on Amazon Bedrock so that its output includes `ping` keep-alive events. Those events are safe to ignore.